# When an outside read asks for approval instead of failing

In a Code session of Claude Desktop on third-party (3P), a shell command that Claude Code recognizes as reading outside the working directories may ask for approval even though `blockReadsOutsideWorkingDirectories` is in the configuration. This happens when the read block has been narrowed to Claude's file tools only. The narrowing occurs when Claude Desktop's policy is merged with a Claude Code policy (`parentSettingsBehavior` set to `"merge"`) and that Claude Code policy uses `sandbox.filesystem.allowManagedReadPathsOnly`. An organization that depends on the read block should omit that key from the Claude Code policy it deploys.